A 93% privacy rating from Common Sense Media went to one Claude-powered platform for K-12 teachers and students. The comparison with competitors comes from Anthropic's customer case study, which states that the score significantly outperforms other AI platforms. The case study connects the rating to the company's commitment to privacy and to responsible use of AI. The platform that received the 93% is MagicSchool.